**I keep some skills in a separate tooling folder outside my project. Can I pull them into one Claude Code session without copying them?**

Pass that folder to Claude Code with the `--add-dir` flag. Any skill stored at `.claude/skills/<skill-name>/SKILL.md` inside the added directory loads for that session:

```bash
claude --add-dir ../tooling
```

With that command, a skill at `../tooling/.claude/skills/lint-report/SKILL.md` becomes available. The skills must sit under the added directory's own `.claude/skills/` folder. The scope is the session you passed the directory to, so this doesn't install the skill for your other projects the way the personal location `~/.claude/skills/` does. The load depends on the `project` setting source, which is on by default, and a `strictPluginOnlyCustomization` policy, bare mode, and `--safe-mode` each restrict it further.